A Skill version ID, such as `skver_01AbCdEfGhIjKlMnOpQrStUv`, is the value you supply to pin an Agent Skill to one version in a Claude Messages API request. You can get it in two places: the response returned when you create a version, or the List Skill Versions API. The ID is always a string, so quote it in JSON or YAML even when it looks numeric. In Python:

```python
from anthropic.lib import files_from_dir

new_version = client.skills.versions.create(
    skill_id="skill_01AbCdEfGhIjKlMnOpQrStUv",
    files=files_from_dir("financial_skill"),
)
print(new_version.id)
```